A museum's digitization team has hundreds of catalogue files to clean, and its developer set one limit for both planning and parallelism: low values starve the plan, and high values launch everything together. Anthropic's orchestration mode example for the Claude API (Python) separates them. `MAX_TOTAL_SUBTASKS` bounds how many subtasks the model can queue in one call to Workflow, the tool that fans work out to subagents. `MAX_CONCURRENT`, set to 10, bounds how many run at once; the PHP port is sequential and ignores it.

Overflow subtasks are not run, and the tool result opens with a note that says how many were dropped.

```python
subtasks = all_subtasks[:MAX_TOTAL_SUBTASKS]
dropped = len(all_subtasks) - len(subtasks)
# ...both waves run and their output is collected in joined...
if dropped > 0:
    joined = (
        f"(note: {dropped} subtasks beyond MAX_TOTAL_SUBTASKS={MAX_TOTAL_SUBTASKS} were not "
        "run; rerun them in a follow-up Workflow call)\n\n" + joined
    )
```

The total cap applies per call. A production harness would also track subagents launched across the whole session.